**A conversation about a slow first word in a streamed Claude reply**

Two engineers look at a coding helper that streams responses from the Claude API, uses thinking (Claude's reasoning before it answers) and calls tools.

**Priya:** Users wait through a run of thinking text before the answer shows up, and our interface never displays that text.

**Marco:** Then change the thinking `display` value to `"omitted"`. The API stops sending thinking text ahead of the streamed answer, so the answer can begin earlier.

**Priya:** Good. I'll tell finance that our costs drop too.

**Marco:** Don't. We pay for all the thinking Claude does under every `display` value. `"omitted"` buys an earlier start in a stream and leaves the price where it was.

**Priya:** What about the opposite case? When I debug, can I pick a value that gives me the unprocessed reasoning?

**Marco:** There isn't one. Raw thinking never comes back through `display`. Needing it is rare, and the route is to contact Anthropic sales at sales@anthropic.com.

**Priya:** Since we never show thinking, can I throw the thinking blocks away once a response arrives?

**Marco:** Not while a tool loop is running, meaning while Claude calls a tool and we return the result. There we have to store the blocks and send them back.

**Priya:** And between ordinary turns?

**Marco:** There it is a recommendation and not a requirement. Models that keep earlier thinking blocks make use of that reasoning, so I would return the blocks on those turns as well.